**Why a write to a mounted memory store is accepted or rejected**

When a Claude Managed Agents agent tries to save a file in a mounted memory store (a beta, persistent document collection), the filesystem applies the store's access mode. On a writable mount, the change becomes a memory version, an immutable entry in the audit trail that is credited to that session. On a mount that only permits reading, the write is refused. The setting behind this is `access` on the session's `memory_store` resource. Leaving it out gives `read_write`, and the other supported value is `read_only`.